# Questions from Claude Desktop users about Auto mode on a gateway

These answers are for people whose organization runs Claude Desktop on third-party (3P) through an LLM gateway.

**What does Auto mode check?**
A safety check examines Claude's actions and stops any that it judges risky. By default, your session asks the model provider behind the gateway for that review, and the request tells the gateway and the provider about the session, for example folder paths and a user name.

**My turn in Code stopped at a card saying "Auto mode switched to its built-in safety check for this session". Is something broken?**
You can go on working. When Code presents that text on a card, the turn is paused until you select **Continue**.

**Why is Code asking me to approve actions under "Auto mode can't check actions in this session"?**
Claude Code's built-in safety check has ended, so the actions it used to review now come to you for approval.

**Is it safe to approve them quickly?**
Nothing has screened those actions. Read each one before selecting **Allow once**.

**What happens if I select Deny?**
The turn ends.

**My scheduled task refused an action and never asked me. Why?**
After the built-in check has ended, Claude Desktop refuses these actions outright in three situations: in a task, in a scheduled task, and where Auto mode block rules are set.

**Who should I tell?**
Contact the person who manages Claude Desktop or the gateway for your organization.